**My teammate's pull request hands `Anthropic(...)` a plain `httpx2.Client` for our proxy setup. Since the SDK runs on `httpx2` now, is that fine to approve?**

Ask for a change. The Anthropic Python SDK has been built on `httpx2` since version 1.0, but a raw `httpx2.Client` is still the wrong object for the `http_client` argument. The SDK provides its own classes for this purpose: `DefaultHttpxClient` for synchronous code and `DefaultAsyncHttpxClient` for async code. Using them keeps the SDK's default timeouts and connection limits in place while you customize something like a proxy.

```python
from anthropic import Anthropic, DefaultHttpxClient

client = Anthropic(
    http_client=DefaultHttpxClient(proxy="http://my.test.proxy.example.com"),
)
```

A client from the older `httpx` package must never be passed either, because objects from that package are rejected or fail at request time.